**Q: I assumed Mintlify went straight to Claude without comparing other providers. True?**

No. According to Anthropic's case study, Mintlify, the developer documentation platform, evaluated multiple AI providers before choosing Claude, and it used one metric for each of two products. For its AI documentation assistant, which answers developers' questions, it measured resolution rate. For its documentation agent, which opens pull requests to bring docs back in line with code, it measured merge rate. The case study says that Claude consistently outperformed the alternatives on both resolution rate and merge rate.